**How to move from the stand-in deploy to your own slow tool**

This procedure adapts the Python SDK tutorial client for async tools in Claude Managed Agents (beta, header `managed-agents-2026-04-01`). Async tools let a client message the agent while a custom tool call is open, and the session must have them turned on.

1. **Keep the pattern intact.** Start the tool in the background when its call's event arrives, and message the agent while it runs:

   ```python
   case "agent.custom_tool_use" if event.name == "deploy":
       threading.Thread(target=deploy, args=(event.id, event.input)).start()
       send_message("While that runs, draft the release note.")
   ```

   Here `send_message` sends a `user.message` event. The `deploy` function calls `run_deploy` and sends a `user.custom_tool_result` when the result is ready. A failed deploy gets an error result, because a call stays open until it has one.

2. **Rehearse with a slow tool.** The stand-in `run_deploy` sleeps for only 2 seconds, and it can complete before the tutorial's `claude-opus-5-6` agent drafts the note. Raise the sleep to 60 seconds so that the draft has time to arrive first. Use a new session for that run.

3. **Compare your session with the program's assumptions.** There are three: a single `deploy` call, a session with no budget, and no other call waiting on the client. Separately, the program ignores permission outcomes, which limits it to tools on `always_allow`. Custom tools created through the API have that setting by default.

4. **Swap in the real work.** Put your own deployment code where the `run_deploy` stand-in is.

5. **Handle failures.** An application needs code for cases such as the event stream ending early, so add it before relying on the client.